**Q: Skill, hook, and a PR check all for the same rule feels redundant. What does each layer in Claude Code add?**

Each covers a different gap. The skill, a SKILL.md of instructions, makes violations rare by steering Claude as it writes, though it is only advisory. The hook, a script Claude Code runs on matching actions, makes violations close to impossible by catching them at the edit. Running the same check on the pull request catches anything that reached the branch another way. That last case is real: a hook with the matcher `Edit|Write` does not fire when a shell command rewrites the file, so such a change gets past the hook and is left for the pull request check.